How can a researcher get AI help on sensitive data while keeping that data unshared? How should a request be phrased so that the answer shows its code, assumptions and sources and can be verified? And once an entire workflow is delegated, how does one test whether the outcome deserves trust? These three questions match the learning outcomes of a beta course on Claude Academy named AI Fluency for Scientists.